**Commands and Events Compared in the Zoom Phone Smart Embed Bridge**

A host page that embeds Zoom Phone Smart Embed in an iframe exchanges two kinds of messages with it: commands that the page sends, and events that the page receives. The Smart Embed postMessage Bridge Pattern, an example in the phone skill of the partner-built Zoom plugin (anthropics/knowledge-work-plugins repository), uses six message types in all, each beginning with `zp-`.

| Type | Direction | What the example does with it |
|---|---|---|
| `zp-init-config` | Page to iframe | Initializes Smart Embed |
| `zp-make-call` | Page to iframe | Places a call |
| `zp-call-ringing-event` | Received by page | Routes to `handlePhoneEvent` |
| `zp-call-connected-event` | Received by page | Routes to `handlePhoneEvent` |
| `zp-call-ended-event` | Received by page | Routes to `handlePhoneEvent` |
| `zp-call-log-completed-event` | Received by page | Routes to `handlePhoneEvent` |

The two commands differ in their `data`. Initialization passes the caller's `config` object directly, whereas the call command builds its data from a number, a caller ID and a fixed `autoDial` flag:

```javascript
{ type: 'zp-init-config', data: config }
{ type: 'zp-make-call', data: { number, callerId, autoDial: true } }
```

On the receiving side, the four call events are treated alike. A `switch` on the payload's `type` sends each of them to the same phone event handler, `handlePhoneEvent`. Anything else reaches a default case that takes no action.

Two operational notes in the example concern events. The dispatcher should stay tolerant of new event types, which the empty default case allows. The page should also persist `event.id` when it is present, for idempotency, so that processing one event a second time has no extra effect.